A Claude user whose patent work calls for searching the open web, SEP technical standards, legal texts and case law, or patent and non-patent literature can reach all of them through one plugin. That plugin is Solve Intelligence, and this range of searchable material is the one stated on its listing in the Claude marketplace, where its tagline is "Search, draft, and chart patents".